**`strictPluginOnlyCustomization` set to `["mcp"]`**

`strictPluginOnlyCustomization` is a Claude Desktop on 3P configuration key. With the value `["mcp"]`, it keeps Code sessions from loading MCP servers that users define on Claude Code's side, in `~/.claude.json`, a project's `.mcp.json`, or with `claude mcp add`. This holds even if `managedMcpServers`, the key for the organization's own servers, lists no server. Before setting it, administrators should update every device to Claude Desktop 19.56994.0 or later, because on an earlier version the key can turn off other settings.